**Stored versus applied settings of a Claude Tag channel**

Two different questions can be asked about a Slack channel in Claude Tag: what the channel stores itself, and what applies in it after the higher settings levels are considered. The default read answers the first, with null marking a setting that the channel does not set and so inherits. A read with `include_inherited=true` answers the second, and it fails with 503 rather than resolve against an unreadable settings level. Both answers arrive in `settings` from Get Slack Channel, `GET /v1/organizations/claude_tag/slack_channels/{id}`, in Anthropic's beta API.